**The proxy gets 35 seconds to stop and the client 70. Are those tied to anything, or can I treat them as independent?**

Each is tied to a timeout in that service's own config. In a Claude Enterprise MCP tunnel on Docker Compose, the proxy's `stop_grace_period` is longer than `shutdown_timeout` in the proxy config (`30s` in the reference file). The client's is longer than `drain_timeout` in the client config (`60s`).

```yaml
mcp-proxy:
  stop_grace_period: 35s

tunnel-client:
  depends_on:
    mcp-proxy: {condition: service_started, restart: true}
  stop_grace_period: 70s
```

The two services are also linked to each other. Because of the `depends_on` entry on `tunnel-client`, Compose stops the client first and the proxy second, and it restarts the client along with the proxy.